**How to pre-populate a critique playground for one document**

The playground plugin's document-critique template, from Anthropic's claude-plugins-official repository, describes a single HTML file in which a reviewer approves, rejects or comments on suggested edits. These steps fill it with content.

1. Read the document's content.
2. Analyze it and generate suggestions. Each needs a specific line reference, clear and actionable text, and a category tag. The five tags are clarity, completeness, performance, accessibility and ux.
3. Embed both the document content and the suggestions array in the HTML.

Each entry in the array has seven fields: `id`, `lineRef`, `targetText`, `suggestion`, `category`, `status` and `userComment`. The `status` value is pending, approved or rejected.

```javascript
const suggestions = [
  {
    id: 1,
    lineRef: "Line 3",
    targetText: "description: Creates interactive...",
    suggestion: "The description is too long. Consider shortening.",
    category: "clarity",  // clarity, completeness, performance, accessibility, ux
    status: "pending",    // pending, approved, rejected
    userComment: ""
  },
  // ... more suggestions
];

let state = {
  suggestions: [...],
  activeFilter: "all",
  activeSuggestionId: null
};
```

The `state` object wraps the array and adds two values: `activeFilter`, which starts as "all", and `activeSuggestionId`, which starts as null.

Write `lineRef` carefully, because the template parses it to tie a suggestion to document lines:

```javascript
const suggestion = state.suggestions.find(s => {
  const match = s.lineRef.match(/Line[s]?\s*(\d+)/);
  if (match) {
    const targetLine = parseInt(match[1]);
    return Math.abs(targetLine - lineNum) <= 2; // fuzzy match nearby lines
  }
  return false;
});
```

The regex accepts "Line" or "Lines" and captures the first number that follows. Matching is fuzzy, so any line within two lines of that number counts. A `lineRef` that does not fit the pattern returns false and matches no line.